Fetch, trade, call: that is the order in which a Cloud Run, App Engine or GKE workload gets from its Google service account to a Claude API response. The fetch pulls a Google-signed identity token from the instance metadata server. The trade happens at `POST /v1/oauth/token` and yields a short-lived access token, recognizable by its `sk-ant-oat01-` prefix, along with `expires_in`, a number of seconds. The call carries that access token to the Claude API. Anthropic's name for this mechanism is Workload Identity Federation, abbreviated WIF.